**A malformed app ID in Linked billing calls**

Sending something other than a client ID in `oauth_app_id` gets a request refused on both user profile calls of Linked billing in Claude Platform OAuth (beta). A correctly formed unlink body looks like this:

```json
{"oauth_app_id": "clid_01ABcDeFgHiJkLmNoPqRsTuV"}
```

Omitting the field from `POST /v1/user_profiles/{id}/unlink` is refused the same way. On the status check, `GET /v1/user_profiles/{id}`, which tells an app whether its customer is linked, the other trigger is a request with no beta header. In all of these cases the Claude API responds with HTTP status `400`.